**Q: If I add a tool to my MCP server for the commerce-agents Managed Agents merchant agent, I take it the agent can't call it until I update the manifest?**

That's correct. The agent's MCP toolset is deny-by-default, so a tool the server adds is unusable until it is enabled in the manifest, `merchant-agent/agent.yaml`.

The enabled tools fall into two groups. Reads and the `stage_*` tools run without confirmation, because staging records a proposal and changes nothing live, and `discard_change` runs the same way. The other two, `apply_change` and `save_memory`, are set to `always_ask`, so the session pauses until they are confirmed.